`anthropics/anthropic` is the only official source address for the Anthropic Terraform provider, the provider that manages an Anthropic organization and Claude Managed Agents resources as code. The provider's README gives the reason this matters: a provider runs with access to the user's Anthropic credentials, and one installed from any other address could read them. In a configuration the address is written like this:

```hcl
source  = "anthropics/anthropic"
```